Whether the confident predicted poses of avelumab, BMS-936559 and DBL2_02 on PD-L1 are the correct ones was left unchecked: the authors made no comparison with the entries PDB 5GRJ, 5GGT or 7XAD. They point to a DockQ calculation as the way to settle it. The word "recognised" therefore means no more than that a confident interface came out of the predictors. This caveat accompanies the Binder Gauntlet back-tests, `binder-gauntlet/backtests.md` in Anthropic's life-sciences repository.